**Worked example: opening a rendered MCP App from a CI harness**

A CI harness needs the MCP Inspector web client to connect to a Streamable HTTP server and display an MCP App (a tool that carries UI) with no clicks. A deep link does this in one navigation. The server here runs at `http://127.0.0.1:3000/mcp` and exposes a tool named `show_weather`.

First, pin the session token so the harness knows it:

```bash
MCP_INSPECTOR_API_TOKEN="$TOKEN" npx @modelcontextprotocol/inspector
```

Next, encode the arguments. The JSON `{"city":"Oslo"}` becomes `eyJjaXR5IjoiT3NsbyJ9` in base64url. The harness then navigates to:

```
http://127.0.0.1:6274/?serverUrl=http%3A%2F%2F127.0.0.1%3A3000%2Fmcp&transport=http&autoConnect=<token>&openApp=show_weather&appArgs=eyJjaXR5IjoiT3NsbyJ9&autoOpen=<token>
```

`serverUrl` takes only `http:` or `https:` values, and a crafted `javascript:` or `file:` value is rejected. `transport` is `http` by default, with `sse` as the alternative. `autoConnect` is a required CSRF gate that must equal the per-launch session token. `openApp` names the tool, `appArgs` is merged over the tool's schema defaults, and `autoOpen` fires the call, which is why it needs the same token.

The Apps tab renders the view in a sandboxed iframe served from a separate port and exercises the `ui/*` bridge. Panels below the frame show the view's `ui/message` submissions and its `notifications/message` logs.

Suppose the view then calls a second tool whose `_meta.ui.visibility` leaves out `"app"`. The Inspector refuses that `tools/call` with `-32602`, and the server never receives it. A tool missing from the server's list gets the same refusal. If the frame tries to navigate away from the document the host loaded, the host removes it and shows why.